**Q: What exactly gets sent to CAISey for the onboarding demo in Claude for Financial Advisors? Does Claude improvise the wording?**

The wording is fixed. The plugin's CAIS onboarding rules tell Claude to put this question to CAISey, CAIS's assistant, word for word:

> What is an interval fund, and how do its repurchase windows work?

Claude is to send it through the `ask_caisey` tool and leave out the `session_id`. Sending it with no `session_id` means the question opens a thread of its own. These instructions apply during onboarding, once CAIS is connected, when Claude shows a new advisor an example of what CAISey can answer.